**Q: Can someone walk me through what happens when a user types "show me analytics" and then clicks around in the MCP App that appears? Does the app call the server itself?**

In the typical MCP Apps flow, the agent sits between the app's iframe and the Model Context Protocol (MCP) server:

1. The agent sends `tools/call` to the MCP server and receives the result.
2. The agent pushes the tool result to the app, which is rendered in the chat.
3. When the user interacts, the app sends a `tools/call` request to the agent.
4. The agent forwards it to the server and passes the fresh data back, and the app updates.
5. The app can send the agent a context update.